Archived logs from November 2024 are being loaded into a new dashboard at an online bookkeeping service, where Claude once patched report templates. The developer writing the parser needs the full list of file operations that could appear in that period.

Those logs come from the first version of the text editor tool. It launched on October 22, 2024 as `text_editor_20241022`, alongside Claude Sonnet 3.5, a model that has since been retired. It provided viewing, creating and editing of files through five commands: `view`, `create`, `str_replace`, `insert` and `undo_edit`.

The parser should accept all five for the old records. Newer traffic differs, because `text_editor_20250429` (April 29, 2025) removed `undo_edit`. For new work through the Messages API, he can declare `text_editor_20250728` with the name `str_replace_based_edit_tool` and match the tool version to the model being called.